A portfolio manager follows both the largest technology companies and a handful of young subscription software firms. She has found that a single set of columns describes neither group well.

Adapting to such specifics is what the comps-analysis skill in Anthropic's anthropics/financial-services repository asks of Claude when it builds a comparable company analysis. On industry context, the skill notes that big tech mega-caps need different metrics than emerging SaaS startups. On sector needs, it says to add relevant metrics early, such as cloud ARR, enterprise customers or developer ecosystem for tech. On familiarity, well-known companies may need less background and more focus on delta analysis. On decision type, M&A requires a different emphasis than ongoing portfolio monitoring. The manager's two groups would each get metrics suited to them, with the emphasis set for monitoring her holdings.